Capitec let its staff choose their own tools once its AI guardrails were in place. Engineers at the South African bank picked Claude Code, and many had been asking for it before the bank rolled it out. Group CIO Andrew Baker explained the choice: "From a software development perspective, Anthropic was way ahead. The decision to use Claude wasn't even a decision."